### What happens when the backup model is maxed out?

*Our fallback target already serves a busy feature near its rate limit. If a refusal needs it at a bad moment, does the API wait, or what do we get?*

You get the refusal. Server-side fallback, in beta on the Messages API, charges each attempt against its own model's rate limits. When the fallback model has no room left, your app receives the refusal rather than an answer.

Sharing a nearly saturated model as your fallback weakens the feature at exactly the moments it's busy. Estimate how many refusals you expect from the requested model, and size the fallback model's limits to absorb that volume on top of its existing traffic. Keep handling `stop_reason` of `refusal` in code for the cases that still get through.